Deleting cached records on the first `404` is risky with the beta Claude Tag API for Claude Enterprise organizations. Try listing your workspaces: when that request also fails, the problem might lie elsewhere and your record might still be correct, so hold on to it while you resolve the listing error. When listing works, the channel or workspace was either removed or reassigned a different identifier. Slack's own IDs let you locate a channel again, and the workspace list supplies the current workspace ID.